The monthly bill is climbing at a job board that uses Claude Sonnet 5 for two features: rewriting employers' postings for clarity, and instantly normalizing job titles as recruiters type them. Both run with default settings.

The effort parameter, which trades capability for speed and cost, defaults to `high` on Claude Sonnet 5, and two lower levels fit here. For the rewrites, `medium` is good for cost-sensitive use cases: it reduces token usage while giving up some intelligence. For title normalization, `low` is a candidate, because it is meant for short, scoped tasks and latency-sensitive workloads that are not intelligence-sensitive.

The team should not move everything to `low` just to save money. That level should be reserved for such tasks, and moderately complex work at `low` effort on Claude Sonnet 5 carries some risk of under-thinking.